Finding and reading records in Zoho CRM from Claude is the job of four tools. Search_Records is the search tool, Get_Record and Get_Records are the singular and plural get tools, and executeCOQLQuery is the query tool. These four are part of the 24 tools offered by the Zoho CRM MCP server in the Claude marketplace.